**I signed out of Claude in Outlook and my conversations disappeared. Can Anthropic restore them? Did I lose my Excel chats too?**

The Outlook conversations cannot be restored. At a sign-out or an account switch, Claude for M365 deletes Claude for Outlook data from the storage it is using on the device, and no server keeps a copy to recover it from.

Your Excel chats were not part of that deletion. Conversations in Excel, PowerPoint, and Word are kept through a sign-out or account switch. Memory notes, which are the notes Claude saves in `claude-memory`, are kept as well.